The address https://react-spectrum.adobe.com is where documentation content for Adobe's React Spectrum component library is available. One plugin in the Claude marketplace on claude.com names this site as the content it uses when providing tools to browse the library's docs. The plugin that draws on it is React Spectrum (S2).